**When the types don't include the field you need**

Code that sends or reads a field missing from the Anthropic TypeScript SDK's type definitions needs a way past the type checker. To read an undocumented property of a response, one option is to cast the response object to the required type. A comment-based option covers that case and also the case of sending an undocumented request parameter, such as `baz` below:

```typescript
client.messages.create({
  // ...
  // @ts-expect-error baz is not yet public
  baz: "undocumented option"
});
```

That comment is `// @ts-expect-error`, and it works for request parameters and response properties alike.